**Q: Which Claude models work with client-side fallback? I assumed it was Opus only.**

It reaches well beyond Opus. Client-side fallback, the beta SDK middleware on Claude Platform that retries refused requests on models you choose, supports twelve models:

- Fable: `claude-fable-5-2`, `claude-fable-5-1`, `claude-fable-5`
- Mythos: `claude-mythos-5-2`, `claude-mythos-5-1`, `claude-mythos-5`
- Opus: `claude-opus-5-6`, `claude-opus-5-5`, `claude-opus-5`
- Sonnet: `claude-sonnet-5-6`, `claude-sonnet-5-5`
- Haiku: `claude-haiku-5-5`

Check your model IDs against the exact versions above. The Sonnet family appears only as 5-6 and 5-5, and the Haiku family has a single supported version, `claude-haiku-5-5`.